Claude Managed Agents (beta) offers two places for an agent's tools to run: a self-hosted sandbox on infrastructure the developer owns, or a cloud sandbox that Anthropic manages. The resource that captures this choice is the environment. For the cloud option in Python, pass a name and a `config` that states the type and networking, then read the new ID:

```python
environment = client.beta.environments.create(
    name="quickstart-env",
    config={"type": "cloud", "networking": {"type": "limited", "allow_package_managers": True}},
)
print(f"Environment ID: {environment.id}")
```